# How to run a plugin's skill with the Claude Code GitHub Action

The Claude Code GitHub Action can install plugins and then invoke a skill that one of them packages. You configure everything with inputs, which are keys under `with:` in the `anthropics/claude-code-action` step.

1. **Supply a credential.** For the Claude API, set `anthropic_api_key`. You can skip it if you use `claude_code_oauth_token` or workload identity federation, and Amazon Bedrock, Google Cloud's Agent Platform and Microsoft Foundry don't need it. With an LLM gateway, put the credential in the step's `env` block.
2. **List the marketplaces.** `plugin_marketplaces` takes plugin marketplace Git URLs, separated by newlines.
3. **List the plugins.** `plugins` takes the names to install before execution, also separated by newlines, in the form `plugin-name@marketplace-name`. Both plugin inputs are optional.
4. **Write the prompt.** `prompt` accepts plain text or a skill invocation such as `/plugin-name:skill-name`. It is optional, and without it Claude responds to the trigger phrase, `@claude` by default.
5. **Add CLI arguments if you need them.** They go in the optional `claude_args` input.
6. **Add Claude Code settings if you need them.** The optional `settings` input accepts a JSON string or a path to a settings JSON file.

This step, for a workflow triggered by `pull_request`, installs the `code-review` plugin and runs its skill:

```yaml
- uses: anthropics/claude-code-action@v1
  with:
    anthropic_api_key: ${{ secrets.ANTHROPIC_API_KEY }}
    plugin_marketplaces: "https://github.com/anthropics/claude-plugins-official.git"
    plugins: "code-review@claude-plugins-official"
    prompt: "/code-review:code-review --comment ${{ github.repository }}/pull/${{ github.event.pull_request.number }}"
    claude_args: '--allowedTools "mcp__github_inline_comment__create_inline_comment"'
```